**Q: Where's the button to delete one Claude Tag thread's transcript?**

There isn't one, either in Slack or in your Claude admin settings. On the Enterprise plan with the Compliance API enabled, you can delete a session and its transcript by ID. The endpoint is in beta and needs a Compliance Access Key with the `delete:compliance_user_data` scope:

```bash
curl --request DELETE "https://api.anthropic.com/v1/compliance/apps/sessions/remote/cse_01SdWvXyZaBcDeFgHjKmNp9Q" \
  --header "anthropic-version: 2026-10-21" \
  --header "x-api-key: $ANTHROPIC_COMPLIANCE_ACCESS_KEY"
```

A `200` response confirms the deletion, which can't be undone. One thread can have more than one session, so send the request for each session ID. For a deletion request that the Claude Tag controls don't cover, contact your account team or privacy@anthropic.com.